# Design note: what egress substitution means for API clients in Managed Agents

Claude Managed Agents never places a vaulted secret in the session's sandbox. For an `environment_variable` credential, sandbox code holds an opaque placeholder, and the real value replaces it once the request has left. The mechanism relies on Anthropic-managed egress and is not supported with self-hosted sandboxes. It suits clients that simply send the key along, and it clashes with three kinds of client that do more.

**Clients that inspect the key.** A tool that checks the credential's format locally examines the placeholder, not the secret. A CLI that insists on a key beginning with `sk-` may therefore fail at startup. A rejection that occurs before any network call has this cause.

**Clients that compute with the key.** Request-signing schemes such as AWS SigV4 derive a signature from the secret. In the sandbox the input to that calculation is the placeholder, so the service rejects the signed request.

**Clients that trade the key for a token.** Substitution works in the outbound direction only. In an exchange such as an OAuth client-credentials grant, the session token that comes back arrives in the sandbox unredacted, where sandbox code can read it.

The third case differs from the others in that the exchange can go through, with the token exposed as its side effect. The safe design moves the exchange out of the sandbox:

1. Your own application performs the grant.
2. It stores the resulting token in the vault.
3. The agent's requests carry a placeholder for that token, which is substituted at egress like any other vaulted secret.